# Federation rules in the Claude API and how they are edited

Workload identity federation (WIF) lets an external OIDC identity, such as a CI job, obtain an Anthropic access token. A federation rule defines this link. In the beta organization endpoints of the Claude API it is represented as a `BetaFederationRule`, an authorization rule that binds the outside identity to Anthropic.

At exchange time the rule evaluates its match conditions and mints an OAuth access token for the resolved target. That token is always scoped to a single workspace in which the rule is enabled. When several workspaces are enabled, the caller picks one during the exchange.

Workspace membership matters in most configurations. If the rule is enabled through `workspace_ids` or `applies_to_all_workspaces`, the target service account has to be a member of the workspace that the token is scoped to. It counts as a member of the default workspace implicitly. A rule that carries only the legacy `workspace_id` binding does not enforce membership.

To edit a rule, send `POST /v1/organizations/federation_rules/{federation_rule_id}`, where the path parameter is the ID of the rule. The operation, Update Federation Rule, is a partial update and returns the `BetaFederationRule`.

Three fields have special update behavior:

- `issuer_id` is immutable, so no update can move a rule to another issuer.
- `match` is replaced as a whole object whenever it is set, and every populated matcher field in it must pass.
- `target` is likewise replaced as a whole object when set. It is currently always a `service_account` target.

Whole-object replacement means that a new `match` is not merged with the stored one. A request that changes one matcher has to repeat any others that should still apply.